**If we already closed a CAPA on this defect and it came back, Claude just carries the old fix into the new 8D, right?**

No. The root-cause-capa skill in Claude for Manufacturing instructs the opposite. A CAPA is a corrective and preventive action record, and the skill's recurrence check can turn up an earlier one that failed. Where it does, the skill tells Claude that D7, the prevent-recurrence discipline of the 8D report, "must address why the earlier fix did not hold" and must not simply restate it.

So the D7 draft has to explain the failure of the previous action, because D7 exists to stop the class of problem and the earlier fix did not achieve that. This requirement is conditional: it applies when the check has found a prior CAPA that failed.